**Limited network access on a shared Claude Code environment**

**Limited** is the network access level an Owner selects to restrict the domains that a shared Claude Code cloud environment can reach. After selecting it, the Owner lists the domains to allow. Shared environments are those an Owner makes available to every member on a Team or Enterprise plan. Organizations with the unified HIPAA configuration applied follow a separate procedure for allowing a domain in a shared environment, because the domains allowed under **Allow network egress** aren't given to shared environments.